**Can one profile bill two organizations?**

No, not within the same app. Imagine a customer that runs two Claude organizations and wants both to pay for usage of a developer's product. A single user profile (the developer's record that stands for a customer) can't cover both, and the reverse is also ruled out: one organization can't be attached to two of the developer's profiles. Because of these limits, the assignment of profiles to organizations should be decided ahead of the first link. The rule is part of Linked billing, the Claude API beta that bills requests to customers' organizations.